**Q: Outcome active, session paused at its budget, interrupt sent. Shouldn't the evaluation be marked interrupted? Claude Managed Agents, beta.**

Not in that state. An outcome is the rubric-graded iterate loop that you start with a `user.define_outcome` event. Ordinarily, sending `user.interrupt` while an outcome is active halts the agent and also marks `span.outcome_evaluation_end.result` as `"interrupted"`.

A budget pause is the exception. Once a session's consumed cost reaches its cap, the session goes idle with `stop_reason: budget_reached`, and a `user.interrupt` sent then is accepted and ignored. The event is never persisted and changes nothing, so it does not set the `"interrupted"` result. Check the session-level `stop_reason` to see whether you are at the cap before expecting that value.